A low live match count does not mean that a TRES Finance rollup rule is idle. Once the rule has been running, its pool of sub-transactions has already been consolidated, and the non-rollup ones that remain are just the latest few awaiting processing. For that reason the current count alone is never grounds for judging the rule. This warning appears in tres-rollup-rules, a skill in the TRES Finance plugin for Claude Code, which also has Claude pass over any (account, assetKey, direction) tuple covered by an Active or Pending rule.